To find out how agentic AI could help with routine enterprise work in documents, spreadsheets and internal processes, Thomson Reuters started a pilot. The product under trial was Cowork, Anthropic's tool for autonomous, non-technical knowledge work. That pilot came after an earlier step, described in Anthropic's Q&A with CTO Joel Hron: the company had already made Claude Enterprise a core AI capability for its own teams.